**Reasons that do not justify a runtime check in the C# SDK**

A clearer error for a value that would fail anyway, more idiomatic code and added robustness all fail to justify a new runtime check of an API response (a model's tool input included) or of types the caller's types already cover. If the code could continue without it, the check is Important. Still allowed are null checks on optional values, security or permission decisions, a tool runner parsing tool input into the declared type, and otherwise-throwing reads into a possibly non-object error body, whose fields pass through as-is. The rule is in `REVIEW.md` of anthropics/anthropic-sdk-csharp.